**I have an Admin API key for our organization. Shouldn't that be enough to edit a federation rule?**

No. The Claude API's Update Federation Rule endpoint (`POST /v1/organizations/federation_rules/{federation_rule_id}`) does not accept Admin API keys. It needs an OAuth access token carrying the `org:admin` scope, and there are two ways to get one. You can log in with the `ant` command line:

```bash
ant auth login --scope org:admin
```

Or the token can come from a workload identity federation rule, which mints OAuth access tokens for an external OIDC identity. Send the token in the header `Authorization: Bearer <token>`. Even with that token, you can manage rules whose `oauth_scope` is `workspace:developer` or `workspace:inference`; rules with other scopes may require a Console session.